Code that tracks the timeline of an organization invite in the Claude API reads RFC 3339 datetime strings. The creation time is in `invited_at`, the expiry time is in `expires_at`, and the acceptance time is in `accepted_at`. Only the acceptance field may be null, so a parser should allow for that. All three belong to the `BetaOrganizationInvite` object that the beta endpoint `POST /v1/organizations/invites`, Create Invite, sends back.